**Q: I'm writing a plain terminal tool with the Claude Agent SDK, no GUI. What's a workable way to handle Claude's clarifying questions?**

Have your `canUseTool` callback (`can_use_tool` in Python) send calls named `"AskUserQuestion"` to a dedicated handler. For each entry in `questions`, print the `header` and `question`, list numbered options with `label` and `description`, then read a line. Numbers map to labels, with comma-separated numbers for `multiSelect` questions joined by `", "`. Anything else, such as "jquery", is used directly as free text. A Python parser:

```python
def parse_response(response: str, options: list) -> str:
    try:
        indices = [int(s.strip()) - 1 for s in response.split(",")]
        labels = [options[i]["label"] for i in indices if 0 <= i < len(options)]
        return ", ".join(labels) if labels else response
    except ValueError:
        return response
```

Store each result under the question text, then return the original `questions` plus `answers`.